**Ship Your First Managed Agent: the setup**

"Ship Your First Managed Agent" is an Anthropic Code with Claude workshop in `ship-your-first-managed-agent/` of the GitHub repository `anthropics/cwc-workshops`. It begins with a Streamlit on-call dashboard that has three pages open and an SRE (site reliability engineering) Agent panel that is offline. Claude Code fills in `agent.py` one part at a time, and the participant makes the judgment calls. The workshop is built to run with a whole room on one API key.